**Q: Last sprint we relocated our MCP endpoint from `/mcp` to `/v2/mcp/` and left a 301 at the old path. Isn't that enough for the claude.ai connector that uses our Claude Enterprise MCP tunnel?**

No, update the connector URL. The tunnel's proxy hands back whatever the MCP server returns, so the redirect is passed along unchanged and appears in the proxy's log as `request completed` with status 301. The same holds for 302, 307, and 308.

Put the server's final path in the connector URL, and keep any trailing slash that the path has. In your case, the URL should end in `/v2/mcp/`, slash included. Research preview tunnels follow this guidance only on release 3.0.0 or later.